**If Claude reads a Slack thread for me in Claude Desktop on third-party (3P), where do those messages travel? I assumed Anthropic relays them.**

Anthropic doesn't relay the Slack connection. Whether you sign in through Anthropic's Slack app or your organization's own, the connection from your device to Slack doesn't go through Anthropic.

The messages themselves follow the conversation. Slack messages that Claude reads or writes become part of it, and the conversation goes to the inference provider configured for your app. On Google Cloud's Agent Platform or Amazon Bedrock, the cloud provider governs that data. With Microsoft Foundry, the Claude API, Claude Platform on AWS, or Claude Models on Google Cloud (Anthropic managed), conversation content, including those messages, reaches Anthropic-operated infrastructure.